For a crossword-building tool, the first milestone is small: send Claude one factual question from TypeScript and confirm that an answer comes back that fits the grid. The developer has a client object ready and wants the minimum request to put around the question.

A basic call in the Claude API TypeScript SDK is `client.messages.create`, awaited, with three fields. `model` names the Claude model, for example `"claude-opus-5-6"`. `max_tokens` takes a number such as `16000`. `messages` is an array of `{ role, content }` entries, and a first request has a single entry with the `user` role.

```typescript
const response = await client.messages.create({
  model: "claude-opus-5-6",
  max_tokens: 16000,
  messages: [{ role: "user", content: "What is the capital of France?" }],
});
```

The answer arrives in `response.content`, an array of content blocks. Its text is read from the blocks whose `type` is `"text"`.